**Triage exercise: four tickets that ask to "remove the MCP tunnel" in Claude Enterprise**

Removal of a Claude Enterprise MCP tunnel is permanent, so each request is sorted before anyone acts on it.

**Ticket A: "We think someone got hold of a token."** This is a suspected compromise. The procedure for responding to a compromised MCP tunnel applies in place of ordinary removal.

**Ticket B: "One of our two clusters is being shut down, and the other keeps the tunnel."** The tunnel is still being served, so the right procedure is removing one cluster or host.

**Ticket C: "The tunnel's page in claude.ai has no Connect tokens section."** That marks a research preview tunnel, as does a **Beta** badge or a **Beta token** on the page. The requester reads "Upgrading from research preview" before anything else.

**Ticket D: "The project ended and nothing needs this tunnel."** Full removal fits. Leaving the ticket open leaves the tunnel stack, the tunnel's software on the cluster or host, running, with its tokens and certificate authority (CA) still stored there.

Ticket D needs two assignees: an Owner (either Owner or Primary Owner) for the work in claude.ai, and an operator who can run commands on every install of the stack. They alternate, completing each step before the next begins:

1. The Owner goes to **Organization settings > Connectors** (claude.ai/admin-settings/connectors) and removes all custom connectors that point at the tunnel domain.
2. The operator stops the stack on each install.
3. The Owner revokes the tokens and archives the tunnel.
4. The operator deletes the stored credentials from each install.